**Recognizing an invite by its ID and object type**

A string such as `invite_015gWxCN9Hfg2QhZwTK7Mdeu`, starting with `invite_`, is the ID of an organization invite in the Claude API's example response for inviting a user by email. It appears in the `id` field, next to `"type": "invite"`, the object type that every invite carries. Both come back from the Create Invite endpoint, reached with a POST to `/v1/organizations/invites`, when the call succeeds with HTTP status 200.

```json
"id": "invite_015gWxCN9Hfg2QhZwTK7Mdeu",
"type": "invite"
```